Spotify's idea-to-production time, meaning how long a developer needs to take an idea and ship it into production, had dropped sharply by the time Niklas Gustavsson spoke with Anthropic's Boris Cherny on Office Hours. Gustavsson, Spotify's Chief Architect and VP of Engineering, said it had been weeks or months a few years earlier and was now an hour or something like that. He qualified this: "Not every idea ships in an hour." Many ideas take lots of exploration first.